Separation between agent sandboxes and the rest of a Kubernetes cluster can fail in two directions when self-hosted Claude Managed Agents uses the standard container runtime, `runc`. Unrelated pods could arrive on a sandbox node, or sandboxes could start next to other workloads. Each direction has its own control. Sandboxes are held away from other workloads by the `scheduling` block of the `runc` RuntimeClass, so removing that block is a mistake. Other pods are turned away from each sandbox node by the taint `cma.anthropic.com/sandbox-node=true:NoSchedule`.